TSP is a tag of eight operations in the Zoom Meetings API. Its account-level path is `/tsp`, where GET gets the account's TSP information under the operation ID `tsp` and PATCH updates it under `tspUpdate`. A third operation, `tspUrlUpdate`, sets the global dial-in URL for a TSP user. The Zoom plugin for Claude in anthropics/knowledge-work-plugins lists these in its Meetings reference.

```text
GET   /tsp                          tsp
PATCH /tsp                          tspUpdate
PATCH /users/{userId}/tsp/settings  tspUrlUpdate
```